Before letting a container platform stop Claude Code jobs at will, Mateo wants two answers. Will a half-run test command linger as an orphan, and will his cleanup script still fire?

When a `claude -p` run (Claude Code's non-interactive mode) receives SIGTERM, Claude Code terminates the process tree of any Bash command still running and records that command as killed in the session. It then runs `SessionEnd` hooks and exits with code 143.

During the exit, Claude Code starts no new tool call, sends no new model request, and runs no hook other than `SessionEnd`. Mateo's cleanup therefore belongs in a `SessionEnd` hook, since Claude gets no chance to tidy up itself. He should also avoid `--bare` for these jobs, because hooks don't run in bare mode.